**Decision guide: which part of "The founder's playbook" fits the problem**

Anthropic's "The founder's playbook: Building an AI-native startup" contains several distinct components. A founder can match a current question to the component that addresses it.

**If the problem itself is still unproven.** The playbook explains how to validate a problem hypothesis with AI. The same material covers mapping a competitive landscape and running customer discovery with AI.

**If AI is generating the code for an MVP (minimum viable product).** The playbook shares practices in three areas: architecture, scope, and security. Their purpose is to keep AI-generated MVP codebases from accruing technical debt.

**If early interest in the product is hard to interpret.** A measurement framework in the playbook is meant for distinguishing genuine product-market fit from early hype.

**If the company has reached Launch and too much depends on the founder's attention.** For the Launch stage, the playbook offers what Anthropic calls an operating system, which replaces founder attention with agentic workflows.

**If the question is which Claude product to use.** A product matrix sets out when and how to use Chat, Claude Cowork, and Claude Code. It runs across each stage of the startup journey, so a founder can consult it at any point.